`tool_addition` and `tool_removal` are Claude API blocks that add or remove tools in the middle of a conversation while the prompt cache stays valid. They replace edits to the top-level `tools` definitions, which would invalidate the tools, system and messages caches together. The blocks go in a system message inside `messages[]`, after the cached prefix. This is a beta feature on supported models such as Claude Opus 5.6, and either of two headers enables it: `mid-conversation-tool-changes-2026-07-01` or `inline-tools-2026-09-15`.